# Planning note: moving Claude Admin API scripts back to the default

**Target state.** A Claude Console organization's default is that no API key can perform sensitive actions, meaning Admin API requests that alter access, weaken protections or move data. The block covers Console Admin API keys, personal keys and service account keys alike. Such requests normally carry an access token with the `org:admin` scope, which is short-lived and so limits the harm from a leak.

**Current state.** Start by checking **Allow API keys to perform sensitive actions** on the Claude Console's Security page. Anthropic switched it on for some organizations so their existing scripts wouldn't break, which means a team can be running under the exception without having chosen it. While it's on, anyone who finds a leaked key can perform the same actions as your scripts.

**Sorting the scripts.** For each script that sends a sensitive request with a key, ask two questions:

- Is the tool unable to send an access token?
- Is it an automated job that has to manage admins, such as inviting one, granting the admin role, or changing or removing one?

Those are the two grounds for keeping the exception. A script that answers no to both should move to an access token. The second question matters because a token from a federation rule can't manage admins.

**Switching a script over.** Supply the token and clear the key, since the SDK and the `ant` CLI send the key when both are set:

```bash
unset ANTHROPIC_API_KEY
```

**Finishing.** Turn the setting off once nothing depends on it. A script that still sends a key then receives a 403 with `api_key_sensitive_actions_disabled` in `error.details.error_code`.